A pottery studio's kiln-scheduling app has two chores around every agent job. It must hand over a file of firing requests beforehand, and it must pick up the finished schedule afterward. The developer assumed each direction would need separate plumbing.

In Claude Managed Agents, the Files API carries traffic both ways. Going in, the app uploads the request file, which can then be used as a session resource. Coming out, the app downloads what the agent saved under `/mnt/session/outputs/`.

```ts
await client.beta.files.upload({ file });                    // input for the session
const response = await client.beta.files.download(fileId);   // output from the agent
```

These TypeScript calls sit in the SDK's beta namespace. The agent should be told to save the schedule in `/mnt/session/outputs/`, since that is the directory whose files a session-scoped listing returns for download.